Hana, an analytics engineer, has written a main instruction file for Claude and a second file listing coding conventions. She wonders whether later updates can list only the file that changed.

They cannot. In the `anthropic_beta_skill` resource of the Anthropic Terraform provider, which manages a Claude skill, each file of the skill is declared in a `file` block. All files go in one top-level directory with `SKILL.md` at its root. Every file must be declared, because a new version contains only the files declared in the resource. If Hana dropped the conventions block, the next version would lack that file. She keeps both blocks, under the same `sql-style` directory:

```terraform
file {
  path   = "sql-style/SKILL.md"
  source = "${path.module}/sql-style/SKILL.md"
}

file {
  path    = "sql-style/conventions.md"
  content = "- lowercase keywords\n- one clause per line\n- prefer CTEs\n"
}
```